Your own PR Steward option, when set to **Off**, keeps Claude Code's PR Steward from starting on the GitHub pull requests that you open later, so you can use a cloud session's auto-fix on them. The setting is not limited to one repository: it covers your pull requests in every repository. A pull request that PR Steward is watching already needs PR Steward stopped on it as well.